Every third-party component that enters Samuel's software inventory needs one field filled in: the terms under which it is released. He handles this list for a midsize agency, and a developer has just added a GitHub automation that brings Claude into pull requests and issues.

The component is Claude Code Action, published in the repository anthropics/claude-code-action. The project is licensed under the MIT License, so that is the entry for Samuel's field. The project's README states this directly and refers readers to the LICENSE file for details. If Samuel wants the exact terms beyond the license name, the LICENSE file in that repository is the document to read.